# Forum answer: "Should I switch compaction off on Claude Haiku 5.5?"

> My Messages API chats on Claude Haiku 5.5 run for dozens of turns with prompt caching on. Compaction adds summary passes that I pay for. Is it cheaper to disable it?

In Anthropic's test, disabling it was the costliest choice. Compaction at a token threshold summarizes the conversation once the prompt reaches a trigger. The default trigger is 150,000 tokens, and the lowest allowed is 50,000. On October 21, 2026, Anthropic ran 45-request sessions on Claude Haiku 5.5 with the 5-minute cache, a 5,000-token system prompt and 10,000 tokens of filler in each user turn:

| Setting | Cost per session (USD) |
| --- | --- |
| No compaction | $0.729 |
| Trigger of 150,000 (default) | $0.272 |
| Trigger of 90,000 | $0.082 |
| Trigger of 50,000 | $0.075 |

The more useful change is a lower trigger. Claude Haiku 5.5 bills prompts over 100,000 tokens at long context prices, and the default lets a conversation grow past that size: 15 of each session's 45 replies had such prompts. With a 90,000-token trigger, no prompt exceeded 97,269 tokens, so every request stayed at the prices for prompts up to 100,000 tokens.

When you pick a number, count everything. Compaction ran at the first request whose whole prompt had reached the trigger, and the system prompt, cache reads and cache writes all counted.

Your summaries may cost more than these did. The text was filler and the assistant turns were one word, so each summary was only 184 to 640 output tokens.